Anthropic's approach to COBOL modernization defines code testing and validation before any code changes are made. AI designs preliminary function tests, which verify that migrated code produces outputs identical to those of the legacy COBOL. The team then makes three decisions: whether those tests are sufficient, which business scenarios need manual validation by subject-matter experts, and what performance benchmarks the modernized components have to meet.